Aiko's presentation about Claude Code went well, yet two weeks later the data engineers who applauded have not opened the tool. She is wondering whether a longer talk with more examples would change that.

Anthropic's Claude Code champion kit, written for engineers who help colleagues take up the tool, suggests pairing on a first task. Aiko offers one fifteen-minute session to anyone who is getting started, and the two of them work on that person's own code. The reasoning is that a single successful outcome in someone's own code convinces more than any presentation does. The cost is about fifteen minutes per person. A good candidate is a real but contained task, ideally a bug or chore that the colleague has postponed because it is tedious rather than difficult.